A corporate launcher used for Claude Desktop's `/resume` on an SSH host must pass on every option and environment variable that it receives, apart from the credential that it sets. Some of them hold the session to Amazon Bedrock. They also keep the Claude Code engine from using a system prompt or tool definitions that the session file records. Claude Desktop can't always tell if a launcher drops them.